**Q: One of our Claude Managed Agents agents triages emails and has a shell with a credential. Another browses the web and edits records. What should change?**

Both combine untrusted input, meaning text outsiders can write, with real power, and Claude Managed Agents (beta) has a recommended fix for each.

For the email agent, and any agent reading tickets or uploads while holding `bash` with a credential, swap `bash` for a custom tool that does a single job and that your application runs. If `bash` has to stay, set its permission policy to `always_ask` and approve every call.

For the browsing agent, which reads webpages or search results and can also write files or change records, either disable the web tools (`web_fetch` and `web_search`) or limit them to sites you operate or trust.